A network engineer named Ilse is asked whether the company's code server is ready for automated pull request reviews from Claude. The server is a self-hosted GitHub Enterprise Server (GHES), and its name resolves only to a private address inside the office network.

As configured, it isn't ready. Code Review for Claude Code, which posts findings as inline comments on GitHub pull requests, connects to a GHES instance over the internet. The GHES hostname therefore has to resolve to a publicly routable IP address, and internal or private network addresses won't work. Setup would fail with a "Public cannot be private" error.

Before setup begins, Ilse should change DNS or the network configuration so the hostname resolves to a public IP. The feature requires a Team or Enterprise plan and isn't available to organizations with zero data retention enabled.